**Q: Our Compliance API export pulls chats today. Do we need a different endpoint or key for chats from the unified Claude experience? And can we get Claude Docs out as files?**

Neither a new endpoint nor a new key is needed for those chats. Since October 8, 2026, the Compliance API chat endpoints also return chats from the unified Claude experience, using the Compliance Access Key you already hold. This is in beta for Claude Enterprise organizations. If your export calls those endpoints, allow for these additional chats showing up in its results.

As for documents, the same date brought a second addition, also in beta: the Compliance API can download Claude Docs documents as Word files.